The cloud recording path in the Zoom plugin's Meeting SDK Bot (Linux) guide is the alternative to raw media capture, in which the bot receives the audio and video streams itself. The guide, kept in anthropics/knowledge-work-plugins, recommends this path when the desired output is Zoom-hosted MP4, M4A or transcript files. It is not the path for projects that want raw PCM audio and YUV video owned by the bot.